# How to migrate Messages API code from Claude Opus 4.6 to Claude Fable 5.2

The extra steps for older Claude Opus models come in cumulative groups, and every group that includes your current model applies. For Claude Opus 4.6, that means both the "4.7 or earlier" and "4.6 or earlier" groups.

1. **Remove any context-window beta header.** This applies from Claude Opus 4.7 or earlier.
2. **Stop rebuilding history to change instructions.** If your code rewrites past messages to update instructions, send a mid-conversation system message. This is also a 4.7-or-earlier step.
3. **Delete the sampling parameters.** From Claude Opus 4.6 or earlier, take out `temperature`, `top_p`, and `top_k`.
4. **Replace the thinking budget.** Remove `thinking: {type: "enabled", budget_tokens: N}`, which returns a 400 error on Claude Fable 5.2, and choose an effort level. Effort controls how deeply the model thinks.
5. **Count your prompts again.** Identical text can take more tokens than it did on Claude Opus 4.6. With the new counts, revisit `max_tokens` (`maxTokens` in Java and PHP, `MaxTokens` in C# and Go) and any compaction triggers.
6. **Budget for images.** If you send images, allow for their higher resolution and token cost, and update code that rescales coordinates.
7. **Complete the newer models' steps.** The changes from Claude Opus 4.8 still apply, and those include the whole Claude Opus 5 to Claude Fable 5.2 checklist, such as setting the model ID to `claude-fable-5-2` and replacing forced `tool_choice`.
8. **Run a fresh effort sweep.** Pick the `effort` level from results on your own evals. A setting tuned for Claude Opus 4.8 should not be carried over either.